After switching on automatic summarizing for two products, a solo developer sees it work in his research agent and never fire in his recipe chatbot. The chatbot's conversations top out near 20K tokens, and he wonders whether to set the threshold at 15K.

The behavior follows from how server-side compaction works on the Claude API. This feature, the `compact_20260112` entry in `context_management.edits` (passed with the betas `context-management-2025-06-27` and `compact-2026-01-12`), summarizes older turns once the conversation crosses a trigger. The default trigger is 150K input tokens, and the trigger has a floor of 50K. A 15K setting is below that floor, and a 20K conversation never reaches even the lowest allowed value.

Server-side compaction is therefore most useful for long-horizon agent loops such as computer use or deep research. His research agent matches that profile, and the short chatbot sessions do not.